A solo founder building a scheduling assistant keeps hitting the same three questions. Which structure should her agent have? Why did a parameter stop working after she changed models? Should she be caching her prompts?

The claude-api skill holds answers to exactly these kinds of questions. It captures the details that make Claude API code work well, including which agent pattern fits a given job, what parameters change between model generations, and when to apply prompt caching. In a tool where the skill is available, she can bring each question to Claude while she writes the code. According to Anthropic, the result is fewer errors, better caching, cleaner agent patterns, and smoother model migrations.